**My browser use agent on the Claude API gets batch actions, with several tool calls in one turn. I've been tagging every result with `cache_control` so each step becomes its own cache point. Good idea?**

Those markers are accepted, but they don't give you separate cache points. Within a computer use or browser use batch action, a `cache_control` marker on any of the turn's member `tool_use` or `tool_result` blocks takes effect at the end of that batch. Several markers in one batch therefore behave as a single prompt caching breakpoint.

The extras have a cost, because every marker still counts toward the request's limit of four breakpoints. Three markers in one batch use three of the four slots and produce one breakpoint. Use at most one marker in any turn.